During a support call, Adaeze cannot tell whether a customer's Rust client ended up speaking the newer or the older revision of the protocol with their server. She has been guessing from which features seem to work.

A Rust Model Context Protocol (MCP) client built on the rmcp crate can report the answer. After connecting, `session.peer_info()` gives information about the server side of the connection, including the negotiated `protocol_version`. The official MCP client tutorial (version 2026-07-28) reads it, substitutes `"unknown"` when there is no peer info, and prints it beside `tool_names`, the names of the tools the server advertises:

```rust
let protocol_version = session
    .peer_info()
    .map(|info| info.protocol_version.to_string())
    .unwrap_or_else(|| "unknown".to_string());
println!("Connected over protocol {protocol_version} with tools: {tool_names:?}");
```

The line is useful with `ClientLifecycleMode::Auto`, which probes for `2026-07-28` and can fall back to the `2025-11-25` handshake.